`mcp-client-2026-09-15` supersedes `mcp-client-2025-11-20` on requests that use the MCP connector. The newer beta includes the older one, so it is sent in place of it. Availability covers the Claude API and Claude Models on Google Cloud (Anthropic managed). Paired with the `inline-tools-2026-09-15` beta, it is the header that allows an MCP connector server's tools to be defined in a mid-conversation message.